**How to announce the final cost when a Claude Managed Agents session reaches its budget**

Suppose a Managed Agents session runs a long research job, and you want to post a message with the amount spent as soon as the job hits its spending limit.

1. **Create the session with a budget.** A budget is a cap on the session's list cost, and its amount is given in cents, so "500" means $5. Let the budget do the enforcing instead of polling usage and sending `user.interrupt` yourself, since the platform checks the cap before each model request.

2. **Open the session's event stream** with `GET /v1/sessions/{id}/events/stream`. Use the session stream, because the streams of child threads do not carry `session.usage`.

3. **Remember the latest `session.usage` event.** It is a cumulative snapshot with token totals, `list_cost`, `active_seconds`, `server_tool_use` counts and, when the session has a budget, an echo of `budget`. That echo puts the cap and the spend in one payload.

4. **Wait for `session.status_idle` and read its `stop_reason`,** which says why the session stopped and what it needs from you. When the session pauses at the cap, the reason is `budget_reached`, and a `session.usage` event always arrives immediately before that idle event. A reason such as `{"type": "requires_action", "event_ids": ["sevt_123"]}` means something else: the session is blocked on a tool result or confirmation.

5. **Post the stored `list_cost`.** It has the shape `{amount, currency}` and is rounded to the nearest cent. It already covers the work that hit the cap, so no extra fetch is needed.

A client that polls rather than streams finds the same `session.usage` event in the list returned by `GET /v1/sessions/{id}/events`.